**Q: I'm confused by `computer_20251124` versus `computer_toolset_20260801`. Which one goes with which recent Claude model?**

`computer_20251124` is the earlier computer use tool, and `computer_toolset_20260801` is the newer toolset. The rules by model:

- **Claude Opus 5.5:** computer use needs `computer_toolset_20260801`.
- **Claude Sonnet 5.5:** computer use needs `computer_toolset_20260801` on the Claude API and Google Cloud.
- **Claude Opus 5.6 and Claude Sonnet 5.6:** `computer_20251124` isn't supported on any platform, Amazon Bedrock included.

An agent still built on `computer_20251124` therefore has to leave that tool behind before it can use Claude Opus 5.5 or either 5.6 model, or Claude Sonnet 5.5 on the Claude API or Google Cloud.